The team behind a recipe app has `ANTHROPIC_API_KEY` exported in the shell they use every day. One of them now runs a Ruby script in that shell to register the company's Amazon S3 bucket with Anthropic. He exported his admin token too, yet the requests go out with the API key.

This follows from credential precedence: with both `ANTHROPIC_AUTH_TOKEN` and `ANTHROPIC_API_KEY` set, Anthropic's SDKs, Ruby included, send the API key. His script calls the Admin API for customer-owned storage, the part of Enterprise Frontier Safeguards (beta) that keeps a workspace's Sealed Safety Data in your own bucket, and those calls need an access token with the `org:admin` scope from an account with the admin role.

He should set the token variable and clear the other one:

```bash
export ANTHROPIC_AUTH_TOKEN="<org:admin access token>"
unset ANTHROPIC_API_KEY
```